After two acquisitions, a railway-hobby media company has services in many languages, all producing long layout-building guides with Claude. The platform lead wants a cheat sheet for having each Anthropic SDK continue paused responses without hand-written loops.

The feature is automatic resuming for Resumable Messages, a Claude API beta that finishes one assistant turn across several requests. Each helper is passed when the client is created, with a limit on resuming requests per turn.

| SDK | Helper | Interface it acts on |
|---|---|---|
| Python | `BetaAutoResumeMiddleware` | `client.beta.messages` |
| TypeScript | `betaAutoResumeMiddleware()` | `client.beta.messages` |
| C# | `BetaAutoResumeHandler` | `client.Beta.Messages` |
| Go | `betaresumption.WithResumes()` | `client.Beta.Messages` |
| Java | `BetaAutoResumeInterceptor` | `client.beta().messages()` |
| Rust | `beta_max_resumes()` | `client.beta().messages()` |

In PHP, automatic resuming applies to requests through `$client->beta->messages`. The API bills every request that the SDK sends.